`proposed-detectors.md` is the file that holds the result of the propose-detectors workflow in the fraud-detection skill of Anthropic's anthropics/healthcare repository. PROPOSE-DETECTORS.md instructs Claude to take whatever the workflow returns, write it to the path below, and then surface it to the user.

```
$FRAUD_OUT_DIR/proposed-detectors.md
```

The workflow itself looks for claims patterns that the skill's 22 detectors don't cover.